**Q: In the template that ships with Anthropic's clinical-trial-protocol skill, ITT means everyone who was randomized, and the modified version can be narrower. Do I have that right?**

You do. Section 9.3 (Populations for Analyses) of `FDA-Clinical-Protocol-Template.md` in anthropics/healthcare defines the Intention-to-Treat (ITT) Analysis Dataset as all randomized participants. For the Modified Intention-to-Treat Analysis Dataset, the template gives an example instead of a strict definition: participants who took at least one dose of study intervention and/or have some particular amount of follow-up outcome data. "Study intervention" is the template's term for the drug, biologic or device being studied.